**Legacy ZDR, HIPAA readiness, and EFS ZDR**

Legacy zero data retention (Legacy ZDR), HIPAA readiness, and Enterprise Frontier Safeguards (EFS ZDR, in beta) are the three data handling arrangements that Anthropic offers for the Claude API. Which API features fall under each one is recorded in Anthropic's feature eligibility table. Standard retention outside these three arrangements is described in Anthropic's commercial data retention policy and its consumer data retention policy.